**Q: Where does project-artifact get the text for a detailed PR write-up?**

From the PR's own description and, optionally, the git history. When a pull request gets its own write-up on the status page, the project-artifact skill tells Claude to fetch the PR body for the narrative of what landed and how it was verified:

```bash
gh pr view <n> --json body
```

If the write-up will include a commit table, Claude also lists the branch's commits against its base:

```bash
git log --oneline <base>..<branch>
```

The second command is needed only when a commit table will be shown.